**The Inspector panel**

The Inspector panel is a part of the Console session viewer for Claude Managed Agents. It shows four kinds of information about a session: cost, raw events, per-tool statistics, and per-thread activity. Anthropic listed it in the Claude changelog on August 19, 2026, alongside the viewer's timeline minimap and its transcript grouped by model request, as a way to see where a session's time and money went.